At the end of each quarter, Devendra, a finance manager at an engineering firm, is asked how much of the company's Claude spending belongs to each line of work. The firm already has internal codes for its work, and he would rather reuse them than invent a second labeling scheme.

Project tags fits this need. According to the Claude changelog, Project tags is now generally available for eligible Claude Enterprise organizations. Users tag projects, chats, and sessions with codes that their organization already uses, and can then see most of their spend by tag. If Devendra's colleagues apply the firm's existing codes to their projects, chats, and sessions, he can read the spending against those same codes.

He should keep two limits in mind. His organization has to be an eligible Claude Enterprise one, and the view by tag covers most of the spend, which is not a promise of all of it.